`/cma-server/console/features` needs to get through each proxy that sits in front of a self-hosted Claude Managed Agents server. Passing the path is half of the requirement: the caller's `Authorization` header must be forwarded along with it. When a proxy doesn't pass both, risk detection can be missing from the console. The rule applies to every proxy on the route, so review all of them when there is more than one.